**Q: Every new thread I start with Claude in my Slack channel, I retype "be brief, use tables." I figured it forgets everything between threads. Any way around that?**

You can save those preferences once. Tell Claude Tag how the channel should behave and ask it to remember:

```text
@Claude remember for this channel: keep replies short, and format digests as tables
```

Later sessions in that channel start from what you saved, so new threads pick up the short replies and table format without a reminder. This works because each Slack channel keeps its own channel memory, whether the channel is public or private. A one-to-one DM is different: what Claude does in a DM sits outside channel and workspace memory.